"Where do I paste the API key?" reads a ticket from a contractor building a practice-plan generator for music schools. The product calls Claude Models on Google Cloud (Anthropic managed), and each school needs its own identity so that requests can be attributed to it.

That identity is a user profile, and no API key is involved. On Claude Models on Google Cloud (Anthropic managed), you create user profiles in your organization on that platform and authenticate with Google Cloud credentials. There are two routes for the calls: the latest version of the SDK client for Claude Models on Google Cloud (Anthropic managed), or the organization-level base URL.

Once a school has a profile, pass its ID through the SDK's user profile argument on each request. The SDK sets the `anthropic-user-profile-id` header from it. Profiles created in this same organization require no linking beforehand.